**Q: If I put time into writing skills for Claude, am I locked in, or can they be used elsewhere?**

They can be portable. Agent Skills is an open specification, published at agentskills.io, and following its guidelines lets the skills you create work across platforms that adopt the standard. The condition matters: portability applies to platforms that have adopted Agent Skills, so check for that wherever you plan to reuse a skill.

Review the specification while building your custom skill. On Anthropic's side, skills are available on Claude's Free, Pro, Max, Ultra, Team and Enterprise plans with code execution enabled, and in beta for Claude Code users and for API users using the code execution tool.